**`CLAUDE_CODE_DISABLE_INLINE_SHELL_RM_PROMPT`**

`CLAUDE_CODE_DISABLE_INLINE_SHELL_RM_PROMPT` is a Claude Code environment variable. Set to `1`, it turns off the check on a critical path typed directly in a shell `-c` script, such as the `~` in `bash -c 'rm -rf ~'`. Critical paths are directories that Claude Code protects from `rm` and `rmdir`, including your home directory and the filesystem root. The variable has to be set in the environment that launches Claude Code:

```bash
export CLAUDE_CODE_DISABLE_INLINE_SHELL_RM_PROMPT=1
claude
```